To keep an important action matched to what the user actually requested, Anthropic runs a check before its proactive work agent takes that action. A separate safety system does the checking, and the same one, called a classifier, guards Claude and Claude Code. Users have controls of their own as well: history can be deleted, the agent's memory can be reset, and the agent asks first before learning a person's writing style. These protections apply to Claude Duet.